**I'm new to administering this. Our developers run Claude Code cloud sessions, and each one sets things up differently. Can I give everyone the same setup?**

You can if you're an Owner. On the Cloud environments page on claude.ai, Owners create organization-shared environments. A shared environment fixes the network access level, the environment variables, and the setup script for members' cloud sessions. The same page lets Owners turn off personal environments.

Picking the organization's default environment is a separate step in a different place: claude.ai/admin-settings/claude-code. Projects have their own switch too, and Owners turn them on or off for the whole organization on the Projects page. Cloud sessions require a Claude subscription.